**Sometimes I have an idea for using AI with my class and I honestly can't tell whether it crosses a line. Does Claude Academy's teacher course suggest what to do in that moment?**

It does. AI Fluency for K-12 Educators gives four example responses for times when you're unsure whether an AI use is ethical: pause, consult a colleague, review district guidance, or pilot cautiously. They are illustrations for a commitment that you complete in your own words during the ethics lesson, which begins "When I'm unsure whether an AI use is ethical, I will:". You might write that you will pause and talk to a colleague first, or you can name a different step that suits your practice.